**I opened `/model` and the older models aren't listed under the current ones anymore. They've been removed from Claude Code's picker, right?**

They are still in the picker, only grouped differently. Claude Code 2.1.319 changed `/model` so that older models sit under a row called "More models" instead of being listed after the current ones. Open that row to see them.

A later release refined this further: "More models" became an unnumbered row below every other row, and older models open under it without renumbering the rest of the list.